Detaching a Slack channel's own Claude Tag bundle from the channel blocks its channel managers from saving settings there. They see an error saying that the channel's configuration was suspended by an administrator, and they don't receive a new bundle as a replacement. Attaching the bundle again restores their access. A bundle holds credentials, domain entries, repository grants and plugins, and channel managers are Enterprise plan members who set up specific channels without needing the Owner role.